After taking over as administrator of her sales team's Fibery workspace, Helen suspects it is cluttered. She sees what look like duplicates, leftovers from old experiments, and areas that nobody ever filled in or explained. She wants to know what is wrong before she changes anything.

The Fibery plugin in the Claude marketplace includes `fibery-health` for this purpose. According to the listing, it checks the health of a Fibery workspace or of a Space, including how it is built. The problems it looks for include:

- copied, test and empty Spaces and databases
- missing descriptions
- status kept in selects
- wrong state types
- twin select options

Helen's duplicates, leftovers and unexplained areas match the first two items. She adds the plugin with "Add to Claude" on its claude.com listing, and the check can apply either to the workspace or to a Space.